Lucía edits podcasts on a Mac and sometimes has Claude Code operate a desktop app for her. She would like to answer email while that happens. Her studio partner, on the other hand, liked the way it worked before their last update and wants that back.

The feature involved is computer use, in which Claude uses the apps that a person allows. Claude Code 2.1.340 changed computer use on macOS 15 or later to work in the background, so the user can keep using the Mac. If Lucía's Mac runs macOS 15 or later, she gets this behavior with that release.

Her partner can go back. He runs the following command in Claude Code and changes the setting called "How Claude uses the apps you allow":

```
/config
```